Two of the ten machines in a museum ticket-kiosk vendor's cluster have been set aside for agents. The developer's question is how the cluster will recognize those two and send the agent pods to them.

A label does the marking. When self-hosted Claude Managed Agents runs sandboxes under `runc`, the standard container runtime for nodes that can run neither gVisor nor Kata, every sandbox node gets the label `cma.anthropic.com/sandbox-node=true`. The `runc` RuntimeClass, which is the Kubernetes object that selects the runtime and the nodes for sandbox pods, then names the same label under `scheduling.nodeSelector`:

```yaml
scheduling:
  nodeSelector:
    cma.anthropic.com/sandbox-node: "true"
```

This excerpt is only part of the `scheduling` block. Each of the two nodes also needs the taint `cma.anthropic.com/sandbox-node=true:NoSchedule` to keep other pods off, and the block carries a matching entry under `tolerations`.